Fewer than 100 thinking tokens were spent in every run at the two lowest settings when Claude Opus 5.5 answered a short microservices question three times per level. One setting used 77–97 thinking tokens with 540–569 output tokens; that was `medium` effort. The other used only 14–16 thinking tokens with 468–495 output tokens; that was `low` effort. These ranges come from Anthropic's effort sweep on the Claude API, where effort sets token spend, and they shift with the prompt and the model.